**Q: Which skill backs `/macro-rates` in the LSEG plugin?**

The macro-rates-monitor skill. The `/macro-rates` command in the LSEG Financial Analytics Plugin, found in Anthropic's repository anthropics/financial-services, points to it with this line: "See the **macro-rates-monitor** skill for domain knowledge on macro-rates analysis." The command file itself holds the workflow, meaning which LSEG tools to call, what to compute and how to present the dashboard. For the domain knowledge behind macro-rates analysis, it refers to macro-rates-monitor. The names differ slightly, so look for macro-rates-monitor when you want the skill and `/macro-rates` when you want the command.